An extended warranty company for kitchen appliances keeps its chatbot instructions in one jumbled file, where the welcome message, company background and coverage explanations are mixed together. The developer wants sensible groupings.

The car insurance example in Anthropic's customer support agent guide divides Claude's work into four tasks, and the first two fit this file.

"Greeting and general guidance" covers warmly greeting the customer, initiating the conversation, and giving general information about the company and the interaction.

"Product information" covers providing information about electric vehicle coverage, answering questions about unique electric vehicle insurance needs, answering follow-up questions about the quote or insurance details, and offering links to sources when appropriate.

The remaining two are conversation management and quote generation. Swapping electric vehicles for dishwashers, the developer files the welcome and company background under the first task, and coverage answers, follow-ups and links under the second.